After weeks of home-made trimming code, the developer of a wedding-planning assistant in Go wants the API to manage a long conversation history instead. She looks through `anthropic.MessageNewParams` for a setting and wonders which call it belongs to.

Context editing and compaction on the Claude API are beta features, so the Anthropic Go SDK exposes them through the beta call. The request goes to `client.Beta.Messages.New` with `anthropic.BetaMessageNewParams`, and the setting is `ContextManagement`. Its type is `anthropic.BetaContextManagementConfigParam`, and its `Edits` field is a `[]anthropic.BetaContextManagementConfigEditUnionParam` listing the edits to use.

```go
params := anthropic.BetaMessageNewParams{
    Model:     "claude-opus-5-6",
    MaxTokens: 16000,
    Betas:     []anthropic.AnthropicBeta{"compact-2026-01-12"},
    ContextManagement: anthropic.BetaContextManagementConfigParam{
        Edits: []anthropic.BetaContextManagementConfigEditUnionParam{
            {OfCompact20260112: &anthropic.BetaCompact20260112EditParam{}},
        },
    },
    Messages: []anthropic.BetaMessageParam{ /* ... */ },
}
resp, err := client.Beta.Messages.New(ctx, params)
```

This example selects compaction on Claude Opus 5.6. The edits that clear tool uses or thinking need `context-management-2025-06-27` in `Betas` instead.